Aymeric Zhuo, co-founder of CodeWords maker Agemo, said the company wants "to be known for making automation accessible to everyone." He said everyone should be able to build an automation, whether from WhatsApp, for personal productivity, for time management or for work. Zhuo pointed to Lovable, which he said made website creation accessible, and said Agemo wants to do the same for automation.